"Confirm Endpoint Reachability" is step 1 of the webhooks runbook in the Zoom plugin, a partner-built Claude plugin in Anthropic's knowledge-work-plugins repository. It holds two checks. The webhook receiver must be a public HTTPS endpoint that is reachable from Zoom. Where a reverse proxy sits in front of the receiver, it must route requests to the correct service path.